**Getting Claude to catch its mistakes before review**

An engineer who wants code errors found and fixed before the work reaches a human should hand Claude something to check against every time: tests to run, a build to complete, or a screenshot diff to compare. Whoever is running the session is responsible for putting that check in place. Claude Academy's AI-native SDLC playbook, a course on the software development lifecycle, calls this practice giving Claude a feedback loop.